**Q: My batch builder calls the downloader inside the loop, once per question about the same PDF. Feels wasteful. Better pattern?**

Move the download and encoding above the loop. One `pdf_data` string can serve several Message Batches entries, each with its own prompt. In Python, fetch the bytes with `httpx2`, encode them a single time, and reference the string in every entry:

```python
import base64
import anthropic
import httpx2

pdf_url = "https://assets.anthropic.com/m/1cd9d098ac3e6467/original/Claude-3-Model-Card-October-Addendum.pdf"
pdf_data = base64.standard_b64encode(
    httpx2.get(pdf_url, follow_redirects=True).content
).decode("utf-8")

prompts = {
    "my-first-request": "What are the key findings in this document?",
    "my-second-request": "Extract 5 key insights from this document.",
}

client = anthropic.Anthropic()
message_batch = client.messages.batches.create(
    requests=[
        {
            "custom_id": custom_id,
            "params": {
                "model": "claude-opus-5-6",
                "max_tokens": 1024,
                "messages": [
                    {
                        "role": "user",
                        "content": [
                            {
                                "type": "document",
                                "source": {
                                    "type": "base64",
                                    "media_type": "application/pdf",
                                    "data": pdf_data,
                                },
                            },
                            {"type": "text", "text": prompt},
                        ],
                    }
                ],
            },
        }
        for custom_id, prompt in prompts.items()
    ]
)
```

Every entry still includes its own `document` block, and only the encoding work is shared. Claude's answers are retrieved once the asynchronous batch finishes.